**What grace period should my process supervisor give a self-hosted Managed Agents worker between SIGTERM and the hard kill?**

Allow 30 s or more. Send SIGTERM, then hold off any hard kill for at least that long, so a Claude Managed Agents worker can upload changed memory files and remove its store directories under `/mnt/memory/`.

The waiting only helps if the signal reaches the worker as a cancellation. `EnvironmentWorker`, the SDK worker in Python, TypeScript and Go, installs no signal handlers, so your application has to map SIGTERM and SIGINT to cancellation itself. If the worker ends up killed before teardown, its unsynced memory edits are lost and the leftover directory must be removed by hand before that store is attached again.